**New to Claude Code cloud sessions. If I create a fresh environment, can it reach the whole internet, or nothing at all?**

It starts in between. Every Claude Code cloud environment sets one network access level, and that level controls the outbound connections its sessions can make. The three levels are **None**, **Limited**, and **Full**.

A new environment starts at **Limited** with the **Allow package managers** checkbox checked. Its sessions therefore reach package registries and other domains on the default allowlist, but not every domain; reaching any domain is what **Full** is for. If your organization has the unified HIPAA configuration applied, separate network access guidance exists for that configuration, and you should read it before changing anything.